Not every application can justify running a container for vision tasks. A container holding raw images or videos plus libraries like PIL and OpenCV gives Claude Fable 5.1 the full benefit on dense charts and similar inputs, yet a smaller step is available when that overhead is too high. Supplying the model with a single image-cropping tool, with no container at all, still helps.